**The SAP CAP MCP Server in the Claude marketplace**

The SAP CAP MCP Server is a plugin listed in the Claude marketplace on claude.com, at the address https://claude.com/marketplace/plugins/sap-cap-mcp-server. Its name contains the abbreviation CAP, which stands for the SAP Cloud Application Programming Model. Projects built with that programming model are what the server is meant to support.

The listing describes the purpose in two sentences. The first names the general job: "AI-assisted development of SAP Cloud Application Programming Model (CAP) projects." The second names the capability through which that help arrives: "Enables searching CDS models and CAP documentation." Two bodies of material are therefore searchable. One is the CDS models, and the other is the documentation for CAP.

Under the heading Tools, the marketplace page names exactly two entries:

- `search_model`
- `search_docs`

Both names begin with the word "search," in keeping with a description that centers on searching. The count of tools also equals the count of searchable things: two tools, and two kinds of material. The second half of each name echoes one of them, "model" for CDS models and "docs" for CAP documentation.

An "Add to Claude" link appears on the same page and opens in a new tab.